After some back and forth, Sofia finally has a design review from Claude that she would post on a pull request without edits. Getting there meant explaining what counts as high severity, which exceptions are allowed, and how her engineers like feedback phrased. She dreads retyping all of it next sprint.

In Claude Cowork, she can save that work as a custom skill, which runs with her standards from then on. Once the drift report (the list of departures from the design system) is worth posting, she sends:

```
Make what we've done in this task so far into a skill called /drift-review.
```

A few minutes of conversation lets her layer in severity thresholds, allowed exceptions, the component-to-code mapping and the comment tone her engineers respond to. Sofia then reviews the skill and saves it if Claude has not already done so.